**What sort of prompt-caching bugs on the Claude API slip through a pull request unnoticed?**

Ones that only show up across requests. Three are typical: serialization that isn't deterministic, a library that reorders keys or fields, and a value that holds steady within a single request but changes for the next, such as a timestamp. Each request looks correct on its own, so reading the code seldom reveals them. The cache key comes from the exact bytes of the rendered prompt, however, and a single changed byte invalidates everything after it. To expose these bugs, log consecutive request payloads, strip the `cache_control` markers, and diff adjacent pairs. The first difference within the overlapping part is where the cache broke.